**Troubleshooting the Claude Academy enrollments endpoint**

These entries cover the Admin API endpoint that lists enrollments, meaning members' records in courses on Claude Academy. Several involve reading changes only, which in the Python SDK looks like this, with `last_updated_at` set to the largest `updated_at` already read (for example `"2026-10-08T18:04:10.250000Z"`):

```python
enrollments = client.organization.academy.enrollments.list(
    updated_at_gte=last_updated_at,
    order_by="updated_at",
    order="asc",
    limit=1000,
)
```

**I can't use the endpoint at all.** Check the organization first. It must be a Claude Enterprise organization, and HIPAA readiness must not be enabled. Then check the credential, which has to be an Enterprise Admin API key with `read:academy`. If your current key lacks the scope, the primary owner must create a new one in claude.ai, in the organization you want to read.

**Records I already have show up again.** That is expected, since `updated_at_gte` can include unchanged enrollments. Match on `id`, which an enrollment keeps across changes.

**Someone who left the organization is still in my copy.** The filter never reports an enrollment leaving the list. Deletion of a member's Claude Academy data goes unreported in the same way.

**A returning member is missing, or an email address or course title is out of date.** The filter might not return an enrollment when its member rejoins the organization, and it might not return one after a change of email address or course title.